**Late refusals at `tool.check` and `plugin.register` in Claude Code**

`tool.check` and `plugin.register` are Claude Code mod events where a refusal still holds after `next` has resolved. A `.catch` error handler on either can therefore refuse without testing `next.called`. The shapes are `{ decision: 'deny', reason: 'the reason' }` for `tool.check` and `{ refuse: 'the reason' }` for `plugin.register`. With `guard` as your JavaScript hook:

```javascript
on('tool.check', guard).catch(async () => {
  return { decision: 'deny', reason: 'the reason' }
})
```

On Claude Code v2.1.326 or later, refusing at `plugin.register` keeps out the other mod's whole plugin, not only the mod.